GIS Cloud, a cloud GIS (geographic information system) platform offered as a plugin in the Claude marketplace, makes two statements about its standing in its listing. The first is that it is ISO 27001 certified. The second is that it serves organizations in 60+ countries. Both claims are GIS Cloud's own, placed alongside its description of the MCP server that lets Claude work in a GIS Cloud account.